An admin at an eligible Claude Enterprise organization who wants new chats routed to a model automatically goes to Organization settings > Models. That location holds the control for the unified Claude experience's model router, a beta feature announced on December 14, 2026. The router enabled there is called Auto, and it selects a model and effort level for each new chat.